**`parse(stream=)`, `body=bytes` and `Stream` checks in the `anthropic` Python SDK 1.x**

`parse(stream=)` breaks on the `anthropic` Python SDK 1.x, and `messages.stream()` takes its place. Two further breaking edits belong to the same upgrade from 0.x. A `bytes` value passed as `body=` must be passed as `content=` instead. Any `isinstance` check written against `Stream` must be retargeted.

```text
parse(stream=...)      -> messages.stream()
body=<bytes value>     -> content=<bytes value>
isinstance(x, Stream)  -> retarget the check
```